The `anthropic_beta_claude_tag_*` resources in Anthropic's Terraform provider each declare the complete settings of the Slack channel or workspace that they manage. A change made to those Claude Tag settings outside Terraform is usually temporary, because the next `terraform apply` undoes most such changes. To make a change last, write it in the resource's configuration and apply it. These resources call the Claude Tag API, which is in beta and available only to Claude Enterprise organizations.